The openshell-policy project's test of OCSF JSON export, NVIDIA OpenShell's structured audit log, looked inside the supervisor container on OpenShell 0.1.2 under the docker driver. That container ran as `65534:65534` with a read-only root filesystem, and its `/var/log` was empty and owned by root. The project, which is part of anthropics/claude-quickstarts, expected one of two outcomes: the JSONL file that OpenShell's docs describe, `/var/log/openshell-ocsf.YYYY-MM-DD.log` inside the sandbox, on a writable path, or a startup error saying that export is unavailable.